**Self-test: monday.com's agent-first rebuild**

These exercises cover monday.com's rebuild of its platform around Claude, as reported on claude.com on August 20, 2026. Answers follow each question.

**1. Complete the statement by Orly Stern Izhaki, monday.com's VP of Product, AI Works Platform: "Adopting AI features is not the same as ..."**
The full sentence is "Adopting AI features is not the same as becoming an AI company." On that understanding, Izhaki's team set out to change monday from a work management tool into a place where people and agents get work done together.

**2. Was the transformation driven from the top or by individual teams?**
Both played a part. The mandate to transform the product came from the top. Turning it into concrete product choices, and building their own agents, was left to each team and each employee.

**3. Among the IT agents that monday mapped "from ticket to resolution," which one opens a war room?**
The Incident Agent does. It also detects incidents and triggers post-mortems.

**4. Which IT agent auto-resolves common requests, and which drafts new knowledge-base (KB) articles?**
The Intake & Triage Agent auto-resolves common requests, in addition to classifying tickets and escalating with full context. New KB articles are drafted by the Knowledge Agent, which also detects knowledge gaps.

**5. monday labels its executive-office team "Chief of Staff as a Service." Which agent converts decisions into tracked tasks?**
That job belongs to the Operator Agent, along with booking meetings, prepping briefings, and monitoring priorities.

**6. Name the other two executive-office agents and their jobs.**
The Org Health Agent scans for revenue risks, cost leaks, and failing initiatives. The Strategy Consultant Agent generates action plans and identifies growth opportunities.